`serverUrl`, `serverCommand`, and `serverName` are the three keys for entries in Claude Code's `allowedMcpServers` and `deniedMcpServers` lists, and each entry object holds exactly one. `serverUrl` matches a remote URL, exactly or with `*` wildcards, for HTTP and SSE servers. `serverCommand` matches the exact command and arguments that start a stdio server. `serverName` matches the user-assigned label for either type, exactly and without wildcard expansion, and is not a security control.

```json
{
  "allowedMcpServers": [
    { "serverUrl": "https://mcp.example.com/*" },
    { "serverCommand": ["node", "server.js"] }
  ]
}
```